A hypothesis is the unit counted by "one change per round" in eval hill-climbing, where a Claude-powered app is edited and rerun against a fixed eval. The round carries one explanation of why cases fail, expressed in one patch, and that patch is kept or reverted whole. The number of places it edits is irrelevant. Unrelated fixes are not bundled into it, with a single exception: the breadth pass groups them, for gaps that are each too small to measure alone.